Twice this month, Jorge's pull requests for a transit-timetable service were sent back because his coding agent upgraded libraries while fixing unrelated bugs. Another group manages those versions, and Jorge is tired of reverting the changes by hand.

He needs a written prohibition in CLAUDE.md, the context file Claude reads at the start of every Claude Code session. The example file in Claude Academy's AI-native SDLC playbook, written for an insurer's customer portal whose backend is claims-api, has a section for this purpose:

```markdown
## Things Claude gets wrong
- Do not log request or response bodies in claims-api; they can hold PII.
- Do not bump dependency versions; the platform team owns them.
```

Each bullet states what not to do and gives the reason, which in the first case is personally identifiable information (PII). The second bullet matches Jorge's trouble, and since the mistake has happened twice, the working rule says the correction goes into the file.